Write access to the SSH client's folder isn't something Claude Desktop on Windows inspects, so keeping other users out of that folder is the administrator's job. The app does verify location: after following all links and junctions, the file has to be in `AppData\Local` within the signed-in user's profile folder. It also must not be running with administrator rights. These conditions, among others, decide whether a per-user OpenSSH client, supported from Claude Desktop 4.4212.0, makes the connection for an SSH remote session.